An hour into drafting review notes on a commit-message generator's test suite, an engineer has opinions about its scoring rubric and its case mix. The tool calls the Claude API, and the suite was last touched by someone who has since left. He has not yet tried to execute it.

That attempt comes first in Anthropic's eval health checklist. Before auditing further, run the eval once end-to-end on a handful of cases, or find a recent results file. Either one establishes that the code works today. A surprising number of discussions about eval quality turn out to concern code that does not currently run.

So he sets the notes aside, picks five cases, and sends them through the runner and grader. Once output appears, or a recent results file turns up, the deeper checks on cases, scaffolding, metrics and scoring can begin.